An optician's ad opens with a presenter wearing glasses, and in the second segment the glasses should be off. The shop owner plans simply to say so in the prompt.

The QuickDesign skill's UGC video pipeline says that wording is not enough. For a significant state change from the source image, such as glasses off or a mouth empty when the source shows it full, that segment must get a state-matched reference generated with the image model nano-banana-2, whatever the transition style. The skill reports verifying empirically, for its Seedance 2.0 R2V method, that the reference image overrides action-description wording, so visible state breaks can be expected at cuts without a matched reference.

Pure talking-head segments with no state change reuse the source reference with zero edits. In borderline cases, the agent asks the user before spending credit, as a one-line question in the plan summary.